**Does `ttlMs: 0` mean "never expires"?**

*A server sent my MCP client a TTL of zero. I read that as no expiry, so I cached it indefinitely. Was that wrong?*

Yes, zero means the opposite. Under SEP-2549, the Model Context Protocol (MCP) proposal created 2026-04-09 with Final status, a `ttlMs` (time-to-live in milliseconds) of 0 says the response SHOULD be considered stale immediately, and the client MAY fetch it again each time the result is needed. A positive value works differently: the client SHOULD regard the result as fresh for that number of milliseconds, counted from when it received the response. For example, 5000 gives five seconds of freshness after receipt. The current MCP specification remains authoritative over the SEP.